**`oauth.clientId`, `oauth.callbackHost` and `oauth.callbackPort`**

`oauth.clientId` tells Claude Desktop to sign in to a managed MCP server with an OAuth client that the administrator registered, and not with one that the app registers for itself. It is set on the server's `managedMcpServers` entry in an MDM or bootstrap configuration. Two companion keys cover a client whose redirect URI differs from the default `http://127.0.0.1:53280/callback`: `oauth.callbackHost` is for a redirect URI that uses `localhost`, and `oauth.callbackPort` is for one that uses another port.